Data boundaries, the connector permission model and auditability options are the topics a security team will want explained about a tool that reads local files and connects to enterprise systems. Claude Cowork does both, so Anthropic advises completing the security review ahead of any pilot, early enough that users are not left waiting for it. This advice appears in the guide "Deploying Claude across your organization."